**Troubleshooting: the MCP Inspector does not match a tutorial**

*Symptom.* You ran `mcp dev mcp_server.py` from the Python MCP SDK to open the MCP Inspector, the browser-based tool for testing Model Context Protocol (MCP) servers. The pictures and video in the Claude Academy lesson on the inspector show buttons named "Connect", "List Tools" and "Run Tool", but your screen has none of them.

*Cause.* Those pictures and the video were made with version 1 of the inspector. The `mcp dev` command now starts version 2, in which these three controls changed.

*What to use instead.*

- **No "Connect" button.** In version 1, a "Connect" button sat on the left side when the inspector first opened, and clicking it started the MCP server and loaded its tools. Version 2 shows a card for your server, and you connect by turning on the switch on that card.
- **No "List Tools" button.** Version 1 made you click "List Tools" before you could see every tool that the server provides. The Tools tab in version 2 lists them with no such button.
- **No "Run Tool" button.** The control still exists under a new name. Look for "Execute Tool" in version 2.

*Also check.* Version 2 of the MCP Inspector needs Node.js 22.19 or later, even though the server itself is written in Python. Confirm that the Node.js version on your machine meets this minimum before running `mcp dev`.